# Review: a draft plan for changing MCP governance

A contributor drafts the following plan for the Model Context Protocol (MCP) project:

> "A Core Maintainer will raise the idea verbally, describe it in general terms, and call an informal show of hands two days later. It passes if most of those present agree."

The review checks this plan against SEP-2085 (created 2025-12-05, Final). That proposal established formal procedures for Lead Maintainer succession and for amending the governance structure, added as the Succession and Amendment sections of the MCP Governance document. Because the plan changes governance rules, the Amendment section applies. The comments reflect the design as accepted, since a Final SEP does not track later changes.

**Wrong proposer.** Amendments may only be proposed by Lead Maintainers. The restriction exists to prevent governance churn from frequent proposals, while those most deeply invested in the project can still drive needed changes.

**Wrong format.** A verbal suggestion does not qualify. The proposal must be written and give a clear rationale.

**Too vague.** A general description falls short of the requirement for specific language describing the modification to existing provisions.

**Too fast.** Two days is less than the minimum comment period of five days before voting.

**No record.** The Core Maintainers decide by recorded vote, so an informal show of hands is insufficient.

**Wrong threshold.** A simple majority of attendees cannot pass an amendment. It needs a two-thirds (2/3) majority of all Core Maintainers, which ensures broad support among those actively governing the project.